A game studio audits the Claude workspaces behind its character-dialogue tools. Its script guesses which caps someone set on purpose by comparing each workspace number with the organization's number.

Workspace responses from the Rate Limits API, part of the Admin API, state the origin directly in each limit's `source` field. `{"type": "workspace"}` marks an override stored on the workspace. `{"type": "organization"}` marks an inherited value, where `value` equals `org_limit`, the organization-level number for the same limiter type.

Both kinds show up when `/v1/organizations/workspaces/{workspace_id}/rate_limits` is called with `include_inherited=true`. An inherited limit looks like this:

```json
{
  "type": "output_tokens_per_minute",
  "value": 800000,
  "org_limit": 800000,
  "source": { "type": "organization" }
}
```

The audit script can read `source.type` and report only the `workspace` items as stored overrides.